For a hands-on trial of threat modeling, scanning and triage on a demo target, Anthropic provides an interactive workflow that starts in Claude Code with `/quickstart`. Adapting the tooling to a different environment is the job of a separate skill:

```
/customize
```

That skill updates the harness, and an autonomous harness ships alongside it. All of these come from cloning the `defending-code-reference-harness` repository, which accompanies the guide "Using LLMs to secure source code."